`TaskCreate`, `TaskGet`, `TaskUpdate`, and `TaskList` are the four Task tools in Claude Code. Together with `TodoWrite`, they make up the task-tracking tools. `TodoWrite` takes the place of the four Task tools when this variable is set:

```bash
CLAUDE_CODE_ENABLE_TASKS=0
```

Whether a session has task-tracking tools by default depends on the model and session type: Opus 4.7, Sonnet 4.6, Haiku 4.5, and earlier models get them, as do background and cloud sessions on any model.